Nadia registered her collector with the Claude API under a hostname that resolves to a private office network. It works from her laptop, yet nothing arrives from Anthropic.

For a Claude API telemetry destination (a registered OpenTelemetry endpoint), this counts as an invalid address. The term covers a DNS answer saying that the hostname doesn't exist or has no address, and an address that is reserved or not publicly routable, for example loopback, link-local, private-network or cloud-metadata addresses. The API doesn't connect to such an address. It retries the delivery a bounded number of times, as it does after a timeout.

A DNS lookup that times out or ends in a server failure is classed differently, as a temporary DNS failure. Nadia can tell the two apart in `delivery_health.traces.last_error`, which reads `invalid address` or `temporary DNS failure`. Her fix is a hostname that resolves to a publicly routable address.